**`Unset the environment variable to use your subscription instead`**

The Claude Code message `Your ANTHROPIC_API_KEY belongs to a disabled organization · Unset the environment variable to use your subscription instead` asks you to clear the variable in your shell and relaunch.

On macOS or Linux:

```bash
unset ANTHROPIC_API_KEY
claude
```

In Windows PowerShell:

```powershell
Remove-Item Env:ANTHROPIC_API_KEY
claude
```

Once Claude Code is running, `/status` confirms which authentication method is active.